# What the file-changing tools report: `Write` and `NotebookEdit`

The TypeScript Agent SDK (`@anthropic-ai/claude-agent-sdk`) defines a typed result for each built-in tool. Two tools that change files on disk, `Write` and `NotebookEdit`, describe their changes in different ways.

`Write` returns a `FileWriteOutput`. Its `type` is `"create"` or `"update"`, and it includes `filePath`, `content`, `originalFile` (a string or null) and `structuredPatch`. The patch is an array of hunks, where a hunk is one block of a diff described by `oldStart`, `oldLines`, `newStart`, `newLines` and `lines`. Two fields are optional: the boolean `userModified`, and `gitDiff`, an object with `filename`, `status` (`"modified"` or `"added"`), `additions`, `deletions`, `changes`, `patch` and an optional `repository`.

The kind of write decides what the diff fields hold:

| Write | `originalFile` | `structuredPatch` |
| - | - | - |
| New file | null | empty |
| Overwrite | previous content | empty if nothing changed or the diff timed out |
| Overwrite of content larger than about 10 MB | null | empty, because Claude Code skips the diff |

An empty patch therefore has four possible causes: a new file, a write that changed nothing, a diff that timed out, or oversized previous content. It doesn't prove that the file is new.

`NotebookEdit` returns a `NotebookEditOutput`, which has no hunk array. It gives the file's contents before and after the edit in `original_file` and `updated_file`, along with `notebook_path`, `new_source`, `language`, `edit_mode` and `cell_type`, which is `"code"` or `"markdown"`. The fields `old_source`, `cell_id`, `error` and `old_cell_type` are optional. `old_cell_type` accepts one more value than `cell_type` does: it can be `"code"`, `"markdown"` or `"raw"`.